Imitation can pass for quality in an eval. If the reference answers for a Claude-powered app were generated by one of the models being compared, grading by match to those references favors whichever output most resembles that model. A migration whose references came from the incumbent, the model currently in use, is especially exposed. The way to catch the problem is to learn whether a human wrote the answers, a human verified them, or a specific model produced them. `/claude-api build-eval` asks directly where the expected outputs came from.